How little can an answer to one of Anthropic's Safety Cases contain? It depends on the finding. A clean result needs just one field, the overall judgment. A confirmed violation needs a second field that lists the confirmed categories. Message-by-message judgments are never mandatory in either situation. In the beta Safety Cases API, these three are named `determination`, `policy_categories` and `verdicts`, in that order. The smallest valid set of fields, for a case with nothing wrong, is shown below, and it can't be revised once sent.

```json
{ "determination": "no_violation" }
```